Claude Cowork tasks can run on a schedule. The user sets the schedule, and recurring work then happens without the user having to start it each time. Scheduling is one of the capabilities that belong to Cowork, the mode in which a user delegates a job to Claude and comes back to a finished result. Claude Chat, the turn-by-turn conversational mode, does not offer it.